What should happen when a checkpoint from your organization's beta Access Transparency log carries a signature that does not pass the signature check? Tell Anthropic, either through https://support.claude.com or through your account representative. Which signing key was involved makes no difference to this step or to how the result is classified. The name for that result is a verification failure.